Who reviews a misuse finding depends on how a Claude workspace stores its data. With Enterprise Frontier Safeguards (EFS, in beta), your own team reviews any findings, and review by Anthropic staff is off in every case. With Anthropic-managed storage, a small group of Anthropic specialists can review what the automated monitoring has found, provided that the setting allowing it is on. That setting is called Anthropic Human Review.